Running a Claude Code hook for one kind of subagent means putting its agent type in the matcher: `Plan`, `Explore`, `general-purpose`, or a custom agent's name. For a plugin-scoped agent, use a form like `^my-plugin:reviewer$`, which Claude Code evaluates as a JavaScript regular expression anchored at both ends. The two events that filter this way are `SubagentStart` and `SubagentStop`.

```json
{
  "hooks": {
    "SubagentStop": [
      {
        "matcher": "^my-plugin:reviewer$",
        "hooks": [
          { "type": "command", "command": "/path/to/after-review.sh" }
        ]
      }
    ]
  }
}
```